Keeping a 1M token context window after April 30, 2026 meant changing models for anyone on Claude Sonnet 4 or Claude Sonnet 4.5. Claude Opus 4.6 and Claude Sonnet 4.6 were the migration targets, since they provide that window at standard pricing and need no beta header. The two older Sonnet models were held to the standard 200k tokens, and larger requests produced errors. The cause was the retirement of the `context-1m-2025-08-07` beta, whose header stopped doing anything on them.